One internal portal, three planned panels: staff engagement with Claude, token spending, and a roster of members and invites. The developer at this orthodontic practice group on Claude Enterprise holds a single key and wonders how many of the panels it can feed.

The key is an Analytics API key, meaning an Enterprise Admin API key created in claude.ai with the `read:analytics` scope. It covers two of the three. The engagement panel can call the Claude Enterprise Analytics API, and the spending panel can call the Usage and Cost Analytics API, which reports token usage and cost and accepts the same key. The roster is the exception. Members and invites have their own Admin API endpoints, and `read:analytics` alone does not permit calls to them. For that panel, an Enterprise Admin API key needs other scopes.